The house fonts of Anthropic's small-business plugin are Zilla Slab (`--font-display`), Public Sans (`--font-body`) and IBM Plex Mono (`--font-mono`). They load from Google Fonts, which the plugin's style guide calls the one host the Artifact sandbox allows:

```html
<link rel="preconnect" href="https://fonts.googleapis.com">
<link href="https://fonts.googleapis.com/css2?family=Zilla+Slab:wght@500;600&family=Public+Sans:wght@400;500;600&family=IBM+Plex+Mono:wght@500&display=swap" rel="stylesheet">
```

If a business's brand font is not on Google Fonts, the guide says to keep the house default rather than fight the CSP (content security policy).